A spreadsheet at a public aquarium estimates how large the tank-monitoring agent's conversations may grow. The developer filled it in by guessing from the machine's specifications, and nobody trusts the result.

Guessing isn't needed, since a self-hosted Claude Managed Agents server reports the number when it starts. The startup log contains an `event read limit` line with the value in effect: the most bytes of one thread's events that the server reads into memory. A turn that reads a larger thread ends its session.

While `limits.max_event_read_bytes` stays at its default of `0`, the value follows the container's memory limit:

| Container memory limit | Event read limit |
| --- | --- |
| 6 GiB | 1 GiB |
| 10 GiB | 2 GiB |

After any change to the memory limit, the same log line confirms which read limit the server now uses.